**Only 20 workspaces come back for my telemetry destination**

*Our destination's workspace list is much longer than 20, yet each Claude API call gives me exactly 20 entries. Can I ask for more at once?*

Yes. Twenty is the default page size of List Telemetry Destination Workspaces. The optional `limit` query parameter sets the number of entries per page and accepts values between 1 and 1,000. This request asks for up to 1,000:

```bash
curl "https://api.anthropic.com/v1/organizations/telemetry_destinations/$DESTINATION_ID/workspaces?limit=1000" \
    -H 'anthropic-version: 2026-10-21' \
    -H "Authorization: Bearer $ANTHROPIC_API_KEY"
```

If entries remain after that page, the response's `next_page` field holds a cursor, which you pass as the `page` query parameter on the following request.